Yuki tested her CLI's plugin recommendation in a Claude Code session she had started with `--cloud`. The tool wrote its `<claude-code-hint />` tag, the stderr line that asks Claude Code to offer an official-marketplace plugin, but the install prompt never showed.

Claude Code displays that prompt only in a local, attended session. The workspace has to be on the local machine rather than a cloud or remote one, and the session must not be running unattended. A session launched with `--cloud` never prompts. Neither does a session serving Remote Control, nor an agent-team teammate.

For a meaningful test, Yuki opens an interactive Claude Code session in her own terminal on a local project and lets Claude run the CLI there. The other checks, such as analytics being on, still apply.